Sensor alerts from Anneliese's greenhouse MCP server seem to go missing overnight, and a few arrive twice. She has been counting lines in a terminal to prove it.

The Events tab in the MCP Inspector web client keeps those counts. It is available on a modern-era connection to a server that declares the Events extension. Each subscription gets a card with its mode, state and current cursor, plus tallies of events, gaps, errors, reconnects, duplicates and invalid payloads. **Stop**, **Resume** and **Remove** control the subscription, and **Filter Log** narrows the log to it.

The **Occurrences** log runs newest first. Each payload appears as inert JSON text with a badge for payload-schema validation, interleaved with gap, error, reconnect and termination markers, so Anneliese can see where in the sequence a gap or reconnect happened.